For a bonus to stay out of the FLSA regular rate as discretionary, it is not enough that the employer alone chose the amount, or alone decided whether to pay. Both decisions must be in the employer's sole discretion and be made at or near the end of the period. That reading of 29 U.S.C. §207(e)(3) appears in wage-hour-qa, a skill in Anthropic's claude-for-legal employment-legal plugin, which calls true discretionary bonuses a narrow category.